**Q: What does Claude Approvals do if the classifier in my override finishes without an answer?**

Approvals stops reading at that override and applies the rule's own verdict. For that reason, put the strict verdict on the rule in `.claude/approvals.yml`. To catch a missing answer explicitly, add an override that tests the classifier for `= error` or `= incomplete`, above the overrides that read the answer:

```yaml
    verdict: { claude: comments, seats: 2 }
    override:
      - { if: "claude/code_review = error OR claude/code_review = incomplete", verdict: { seats: 3 } }
      - { if: "claude/code_review = pass", verdict: { claude: approves, seats: 1 } }
```

Be aware that a pull request's author can force a classifier's result to `error` or `incomplete`, even after an answer such as `fail`.